**Which host goes in Authorization endpoint?**

*Token URL is on `auth.abc123.tunnel.anthropic.com`. Same host for the login URL? Claude Enterprise, MCP tunnel, Tunnel OAuth configuration.*

Use a different host. The **Authorization endpoint** field can't hold a URL under `tunnel.anthropic.com`. That endpoint is called by the member's browser, and a tunnel hostname accepts connections only from Claude, so the browser couldn't load it.

Enter the `https://` sign-in URL with the host and port that members' browsers actually use, for example `https://sso.example.corp/authorize`. The URL can be public, or it can sit on your corporate network. In the corporate case, the member's device has to be on that network to reach the sign-in page.